A podcast network's engineer is moving Claude's Kubernetes link to the episode archive onto the right connection. His instinct is to overwrite the stored token in place.

On a Helm install of a Claude Enterprise MCP tunnel, a replacement connect token gets its own new Secret. He first records the old Secret's name from `tunnel.connectTokenSecret`, then runs this and pastes the token that an Owner supplied from the correct tunnel's page:

```bash
(
  printf 'Connect token: '; read -rs TOKEN; echo
  [ -n "$TOKEN" ] && printf %s "$TOKEN" |
    kubectl -n mcp-tunnel create secret generic "tunnel-connect-$(date +%Y%m%d%H%M)" \
      --from-file=connect-token=/dev/stdin
)
```

The Secret's name ends in a timestamp, and `kubectl` prints it. He sets `tunnel.connectTokenSecret` to that name. An install with another name uses it in place of `mcp-tunnel`. None of this is needed if the correct tunnel already lists the install's token, and research preview tunnels need release 3.0.0 or later.